**Answer-key verification in `k12-lesson-plan-creation`**

The `k12-lesson-plan-creation` skill in Anthropic's k12-teacher-skills repository tells Claude to verify a math lesson's exit ticket and every answer key by working the problem. Two things are checked. The stated answer must be the one the problem actually produces. The operation count must also match the standard, so that a one-step-equation lesson exits on a one-step equation.